**Setting the order of retries after Claude declines**

Whichever model you want tried first after a refusal goes at the top, because retries follow the order that you write. A refusal here means a Create a Message response with `stop_reason: "refusal"`, and every category of refusal qualifies. No SDK picks fallback models for you: the option starts out unset. It's called the fallback list, and it belongs to the beta client-side refusal fallback middleware in the Python, TypeScript, C#, Go, Java, PHP and Ruby Claude SDKs. On streaming calls, a refusal with no credit token may reach your code without a retry.